**When channel-level Slack permission isn't enough**

Someone who manages Claude Tag, the Slack integration, for a single channel can't save a credential whose value is kept on Claude Code's self-hosted Agent Proxy. The person saving needs Claude Tag management permission across the organization, and the checkbox on the custom connector form appears only to people who can manage the whole organization. Sessions matter too: one that doesn't go through a self-hosted Agent Proxy can't use such a credential. These rules govern secret references, written `secret:<id>`.